**Two recovery jobs compared: `reconcileLaggingMeetings` and `replayDlq`**

The Zoom plugin in the GitHub repository anthropics/knowledge-work-plugins (partner-built/zoom-plugin) gives two example TypeScript recovery jobs in its reference "Distributed Meeting Creation and Event Processing with Fallbacks". One is a reconciliation scheduler, and the other replays a dead letter queue (DLQ), the holding place for failed messages.

| | `reconcileLaggingMeetings` | `replayDlq` |
|---|---|---|
| Finds work with | `stateStore.listLagging(5 * 60_000, 250)` | `dlq.receiveBatch(100)` |
| Size of one run | Limit of 250 meetings, age of 5 minutes | Up to 100 failed messages |
| Action per item | `reconcile(meetingId, hostUserId)` | `moveBack`, then `ack` |
| Locking | Leader lock `'zoom:reconcile:leader'` | None in the example |

The scheduler wraps its work in `withLock(deps.lock, 'zoom:reconcile:leader', ...)`. The `withLock` helper runs its function only if the distributed lock was acquired, so the instance that gets the lock becomes the leader and the others skip the run. Lagging meetings are reconciled one after another.

The replay worker is shorter:

```ts
export async function replayDlq(
  dlq: { receiveBatch: (n: number) => Promise<any[]>; ack: (msg: any) => Promise<void>; moveBack: (topic: string, msg: any) => Promise<void> },
  topic = 'meeting.create.delayed',
) {
  const failed = await dlq.receiveBatch(100);
  for (const msg of failed) {
    await dlq.moveBack(topic, { ...msg, replayedAt: Date.now() });
    await dlq.ack(msg);
  }
}
```

Each message is stamped with `replayedAt`, moved back to the topic, and acknowledged only after the move. The topic is a parameter whose default is `'meeting.create.delayed'`. In the reference's fallback matrix, a DLQ plus a replay job is the fallback when the webhook processor is down, and buffering events in the queue is the primary response.